**Can I report `{}` as "user didn't tag this session"?**

*Building a dashboard of untagged Claude Code and Cowork sessions from the Compliance API. Seems like a simple emptiness check?*

It would mislabel some rows. On local sessions (Claude Enterprise only), `tags` reflects the latest retained Claude API call, and it comes back as `{}` in cases such as these:

- That call carried no tags.
- That call was made in a claude.ai project.
- The session's organization isn't eligible for tags.
- The session's organization uses a customer-managed encryption key.

The last three don't depend on whether the user tagged anything, and the list isn't exhaustive. If every session in one organization is empty, check its eligibility and encryption key setup first. "No tags returned" is a more accurate column label.